Every artifact (an interactive tool used in Claude) in the Claude for Legal gallery opens with an example. The example lets legal professionals see how the work comes together before they add their own data and connectors. Each answer or output carries a link to its source. Anthropic describes a three-part workflow for these artifacts: a legal professional brings their own documents and sources, Claude completes the first pass, and a lawyer applies their judgment to the results.